Claude in Microsoft Foundry supports both legacy zero data retention (Legacy ZDR) and HIPAA readiness, each with its own condition. Legacy ZDR is limited to eligible customers, is provided on request, and remains subject to Anthropic's approval. HIPAA readiness, the arrangement for protected health information, treats Claude in Microsoft Foundry as an eligible service when you meet the HIPAA readiness requirements set for Microsoft Foundry.